"Are my ad sets chasing the same people?" asks Devon, a freelance media buyer managing Snapchat ads for a chain of gyms. One ad set is meant to reach newcomers, another to win back past visitors, and he plans to test a third group against both.

The Snapchat Ads – Automations.app plugin in the Claude marketplace includes a skill for this, `snapchat-ads-audience-review`. It reviews Snapchat Ads ad-set audiences for overlap, prospecting, retargeting and test design. Overlap is Devon's opening question. Prospecting, meaning reaching new people, describes his first ad set, and retargeting, meaning reaching people who have already engaged, describes his second. Test design applies to the comparison he wants to run. With the plugin added to Claude, Devon uses `snapchat-ads-audience-review` on the audiences of his ad sets, so that all four points are reviewed.